The setup-zoom-mcp skill in the partner-built Zoom plugin refers to two other skills and one document. Under its related skills it names design-mcp-workflow and choose-zoom-approach. A note near the top of the skill directs the reader to CONNECTORS.md in two cases: when unfamiliar placeholders appear, and when there is a need to check which tools are connected.